**Q: I heard BMS gave Anthropic a testimonial about Claude. What did BMS say Claude does for the company?**

BMS is quoted on Anthropic's Claude for Life Science Teams page, and its statement opens with a claim about AI in general: "AI is the single most powerful opportunity BMS has to accelerate our mission for patients." It then credits Claude with three things: agentic capabilities, pace of innovation and security. According to BMS, these let it unlock decades of siloed knowledge for every employee. The company tied this to a longer ambition as well, saying Claude helps it operate in a fundamentally different way as a company in the next decade of biopharma.